Cron, or a comparable external scheduler, is the way to start recurring sessions on self-hosted Claude Managed Agents in one specific configuration: when your own authorization service has taken the place of the built-in roles. The server's native tool for timed agent runs can't be used there. Before switching authorization, plan to move existing timed jobs to the external scheduler, because they will cease without any alert. The native tool affected by this limit is the scheduled deployment.